**Getting a safety change into conversations already running**

Most prompt and tool updates go to new conversations, but a release that withdraws a tool or revises an instruction for safety should also reach conversations in progress. On Claude API models with preserved thinking, such as Claude Sonnet 5.5, editing `tools` or the top-level `system` would put existing thinking at risk of becoming invalid. Append the change instead, on a model that accepts system messages. A revised instruction goes in a system message. A withdrawn tool goes in a system message holding a `tool_removal` block, sent with the relevant beta header.